The last two items on a genealogy website's ticket read "remove old Claude key from deployments" and "delete old Claude key." A developer asks whether the order matters for the record-transcription service, which already has short-lived sign-in configured.

It does. The service is finishing a no-downtime move to Workload Identity Federation (WIF), where an identity provider's JWT is exchanged for a short-lived Anthropic token. As long as `ANTHROPIC_API_KEY` is set, the Anthropic SDK prefers it over the federation tiers, so the service is still running on the key.

First, unset `ANTHROPIC_API_KEY` in every place it is injected: CI secrets, container environment and shell profiles. Then rerun `ant auth status` inside the workload and confirm that the federation source now wins. Only once the service is running on the federated token should the key be deleted, on the Claude Console's API keys page at `platform.claude.com/keys/api-keys`.